A developer building an internal code-review helper edits his prompt wording every few minutes and wants each request to reflect the current text. He has been starting a brand-new conversation after every edit to be sure.

Claude Code 2.1.267 (September 9, 2026) added an option for this kind of iteration on prompt text:

```
claude --system-prompt-snapshot off
```

With the option set to `off`, Claude Code renders the system prompt fresh on every request instead of reusing the prompt recorded for the conversation. The same release also improved prompt-cache stability: subagents, and sessions started with `--system-prompt` or `--append-system-prompt`, began recording the system prompt and tool definitions once instead of re-rendering them. Recording once serves the cache, while `--system-prompt-snapshot off` serves someone who is actively rewriting a prompt.